**Reading the Mercury Plugin's Tool Names: Three Groups Compared**

The Mercury plugin in the Claude marketplace lists its tools by name, and the names sort into subject areas. Three of those areas are compared here: moving money, the records around spending and billing, and treasury and investment holdings.

| Area | Subgroup | Tool names |
|---|---|---|
| Moving money | Requests | `requestSendMoney`, `requestTransferMoney` |
| Moving money | Approval requests | `listSendMoneyApprovalRequests`, `listTransferMoneyApprovalRequests`, `getTransferMoneyApprovalRequest` |
| Spending and billing | Recipients | `getRecipients`, `getRecipient` |
| Spending and billing | Cards and credit | `listCards`, `getCard`, `getAccountCards`, `listCredit` |
| Spending and billing | Invoices | `listInvoices`, `getInvoice` |
| Holdings | Treasury | `getTreasury`, `getTreasuryTransactions` |
| Holdings | Investments | `getInvest`, `getInvestActivity` |

The money-movement area is the one whose names differ in kind. Its two central tools start with `request`: `requestSendMoney` and `requestTransferMoney` set up payments and transfers for approval in Mercury. Three approval-request tools accompany them. Two are lists, one for send-money requests and one for transfer requests, and the third is named for a single transfer approval request.

Recipient, card, credit and invoice tools all start with `get` or `list`. Several come as plural and singular pairs, such as `getRecipients` with `getRecipient`, `listCards` with `getCard`, and `listInvoices` with `getInvoice`. The tools `getAccountCards` and `listCredit` complete the card and credit subgroup.

Treasury and investments follow a parallel pattern of two tools each. `getTreasury` is joined by `getTreasuryTransactions`, and `getInvest` is joined by `getInvestActivity`. All four of those names begin with `get`.